Legacy prompt text, meaning wording left over from an earlier Claude model, does harm in one of two ways on a newer model. If the new model follows an instruction too literally, the price is money. If the text no longer fits the model, the price is accuracy. Anthropic's support-desk evaluation on Claude Opus 5 showed the second kind with three patterns: a retired thinking setting, rules that contradict one another, and a hand-rolled scratchpad that conflicts with the model's own thinking. Removing each one restored accuracy.